Code that parses a list of RBAC Group members from the Claude API has to handle one array, one boolean and one value that is either a string or null. The array of `BetaRBACGroupMember` items is called `data`, the boolean is called `has_more`, and the nullable string is called `next_page`. Together these three make up the top level of the List RBAC Group Members response. The endpoint is in beta, and only Claude Enterprise organizations can call it.